`mcp_toolset` is the `tools` entry type that includes the tools of a declared MCP (Model Context Protocol) server in a Claude Managed Agents agent. Its `mcp_server_name` matches the `name` given in `mcp_servers`. In the TypeScript beta call `client.beta.agents.create`, it can share the array with the built-in `agent_toolset_20260401`.

```typescript
const agent = await client.beta.agents.create({
  name: "MCP Agent",
  model: "claude-opus-5-6",
  mcp_servers: [
    { type: "url", name: "my-tools", url: "https://my-mcp-server.example.com/sse" },
  ],
  tools: [
    {
      type: "agent_toolset_20260401",
      default_config: { enabled: true, permission_policy: { type: "auto" } },
      configs: [
        { name: "web_fetch", enabled: false },
        { name: "web_search", enabled: false },
      ],
    },
    { type: "mcp_toolset", mcp_server_name: "my-tools" },
  ],
});
```